Ingrid, a freelance contractor, copies example code into a client's meeting recorder. The compiler says that one of the functions doesn't exist. The example and the installed library disagree, and she needs to decide which to believe.

For the Zoom Meeting SDK on Linux, the SDK header files decide it. The Meeting SDK Linux reference in the partner-built Zoom plugin (anthropics/knowledge-work-plugins) gives two warnings. The first reads: "Specific methods/types may vary by SDK version. Always check SDK headers." The second is that reference samples may have outdated method names.

For these reasons the reference treats the headers as authoritative and says to always verify method signatures there. Ingrid opens the header for the interface she is calling, finds the method's name and parameters as declared, and changes the copied sample to match them.